`get_pricing_context` is a tool of the merchant agent in Anthropic's anthropics/commerce-agents repository. For a listing, it returns the current price, the cost and `margin_pct`, the allowed range, the two caps, and `demand_signal`. The caps are `max_price_delta_pct` for permanent moves and `max_promotion_discount_pct` for promotion depth. The agent's pricing-promotions skill tells Claude to read this tool first, for each listing involved.